**How far does Claude Platform on AWS drift from the regular Claude API? We use Managed Agents heavily.**

Very little. Anthropic operates Claude Platform on AWS, so treat it as first-party, with same-day API parity apart from per-feature exceptions listed in Anthropic's platform availability reference. The feature-availability restrictions of Amazon Bedrock, a separate service run by AWS, do not apply.

For Managed Agents there are only three differences:

1. A session runs autonomously, meaning without user events, for at most 6 hours before it needs reauthentication. Any user-role event continues it.
2. Sessions on self-hosted environments cannot attach memory stores. Cloud environments can.
3. Self-hosted workers authenticate with IAM/SigV4 or an AWS-Console API key plus the `AnthropicSelfHostedEnvironmentAccess` managed policy. Console-generated environment keys don't work against the AWS endpoint.